Saving state after a CI apply of Claude API resources has to cope with three situations: nothing changed, `main` advanced during the run, or the lockfile is unknown to Git. The first two are covered in the step that follows the `ant` CLI's `ant apply`:

```bash
git diff --quiet claude-lock.json && exit 0  # no change, no commit
git commit -am "Update claude-lock.json [skip ci]"
git pull --rebase  # avoids a rejected push
git push
```

The third is not covered. An untracked `claude-lock.json` is never committed here, so create it with a first apply on your machine and commit it before the workflow is turned on.